**`BetaManagedAgentsMultiagentPredefinedAgentParams`**

`BetaManagedAgentsMultiagentPredefinedAgentParams` represents one agent in a `predefined_agents` list in the beta Claude Managed Agents API. An entry takes one of three forms. It can be an agent ID string, an `agent` reference with an optional `version`, or `self`, which stands for the agent that owns the configuration.

```
BetaManagedAgentsMultiagentPredefinedAgentParams =
  string
  or BetaManagedAgentsAgentParams
  or BetaManagedAgentsMultiagentSelfParams
```